Under `auto`, a permission policy for tools in Claude Managed Agents (beta), a tool call made by the agent can halt until the developer approves it. The reply comes from the event loop, meaning the code that streams the session's events. Two rules govern that reply. When no person is monitoring the run, the loop answers `deny`. The loop also must never send `allow` to every paused call as a blanket response. Java projects need SDK 2.63.0 or newer to use this policy.